**Q: How do I tell if the thing that keeps mods from overriding my permission rules is active in Claude Code?**

You're describing the built-in guard. When it's loaded, a user's mod (a plugin whose event handlers run inside Claude Code) by default can't approve tool calls that your `deny` or `ask` rules or `PreToolUse` hooks would stop. On Claude Code v2.1.333 or later, check like this:

1. Start a local terminal session.
2. Run `/plugin` and open the **Built-in** tab.
3. Search for the `cc-plugin-sec-default` mod.

A check mark on the **Security default** row means the guard is loaded in that session. If the row is missing, or it reads `off by your organization`, the guard isn't loaded in that session.